**Retryable or unrecoverable: sorting thread errors by event**

An error-rate chart for subagents in Claude Managed Agents (beta) should keep two kinds of trouble apart, and the session stream reports them under different event types. After a retryable error the thread reschedules, which shows up as `session.thread_status_rescheduled`. After an unrecoverable error the thread terminates, which shows up as `session.thread_status_terminated`. Counting every terminated event as a failure inflates the chart, because threads that end for reasons unrelated to errors, such as being archived, emit that event as well.